**I've hit an OAuth gap while deploying MCP. Should I just write a SEP, or will the auth group want to vet the idea first?**

Pitch the problem first. Before anyone invests in a SEP, the Model Context Protocol (MCP) Authorization Interest Group puts two standing questions to every problem pitch.

The first is whether the problem is worth solving. The group looks for real deployment demand and checks that the gap lies in the protocol rather than in one product.

The second is whether it belongs here. The right home could be the core specification, an official extension in the `modelcontextprotocol/ext-auth` repository, an unofficial extension, or an upstream standards body.

Drafting follows when both answers are yes, so come prepared to show who needs the fix and where it should live.